Nothing changed in the beekeeping advisor except a date suffix: `web_fetch_20250910` became a `_20260209` version. Requests to one of the Claude models that the app uses now come back with a validation error, while the old definition had worked there with no extra fields.

The suffix brought a different default for `allowed_callers`, the field that says how a tool may be called. Earlier versions of web search and web fetch default to `["direct"]`, where Claude calls the tool itself. The `_20260209` versions default to the code execution caller only, so calls come from inside a code execution container.

A model that doesn't support programmatic tool calling needs the direct setting spelled out, and the Claude API's error message says to set it. Add this field to the tool object:

```json
"allowed_callers": ["direct"]
```

The same setting also disables dynamic filtering for that tool.